Wanting a notice when the company's encryption key stops working, a developer of an invoice-processing tool guesses at the alert's name and registers a receiver for it. The Claude API rejects the request with a `400`.

The receiver is an organization webhook endpoint, a beta feature that needs the `anthropic-beta: webhooks-2026-10-07` header. Its `enabled_events` field lists the event types that the endpoint receives. If that list includes a type that organization webhook endpoints don't accept, the request returns `400`, and the error message lists the accepted types. The developer can copy exact names from the message rather than guess again.

For encryption keys, the names to use are `external_key.failed` and `external_key.recovered`:

```json
{
  "enabled_events": ["external_key.failed", "external_key.recovered"]
}
```

In an update request, `enabled_events` replaces the endpoint's whole list, so the corrected list must include every type the endpoint should keep.